A data engineer is comfortable writing database queries but has never worked with on-chain records. He has to report on activity across many networks, and he doesn't know which table holds what he needs.

Allium's connector for Claude addresses both halves of that problem. According to its marketplace listing, it can find the right table in Allium's schemas and docs, where a schema is the description of the tables available. The listing also says it can run SQL, the database query language he already knows, across 135+ chains. In practice he adds the connector to Claude and describes the data he is after, the connector locates the matching table, and the query runs against it. The listed tools include `search_schemas` and `search_docs` for the lookup and `run_sql_query` for the query.